**Three lesson functions at a music school**

The front-desk assistant of a music school, running on `claude-sonnet-5`, has separate functions to book, move and cancel a lesson, and more are planned. Their descriptions overlap heavily, and the developer keeps rewording them to tell them apart.

For Claude API tool definitions, related operations are best consolidated into fewer tools. A code-hosting integration, for example, would replace `create_pr`, `review_pr` and `merge_pr` with a single tool that has an `action` parameter. Fewer, more capable tools reduce selection ambiguity and make the tool surface easier for Claude to navigate. The school's entry in the `tools` parameter follows the same pattern:

```json
{
  "name": "manage_lesson",
  "description": "Books, moves or cancels one music lesson. Use it when a student asks to change the schedule. The action parameter picks the operation. It does not handle payments.",
  "input_schema": {
    "type": "object",
    "properties": {
      "action": {"type": "string", "enum": ["book", "move", "cancel"]},
      "student": {"type": "string", "description": "The student's name"}
    },
    "required": ["action", "student"]
  }
}
```